A cooking-video producer suspects that either the first seconds of her clips fail to grab people or the clips run too long. Her client also asks whether the audience is growing and how visible the brand is beside its rivals.

The social media table in the `performance-report` skill, part of the marketing plugin in Anthropic's knowledge-work-plugins repository, has a metric for each question. Video view rate is views / impressions and shows how effective the video's hook is. Video completion rate is completed views / total views and shows content quality and length fit. A weak view rate therefore points to the opening, and a weak completion rate to quality or length.

For the client, follower growth rate is net new followers / total followers per period. Social share of voice is your mentions / total category mentions, showing brand visibility versus competitors.